**Q: My understanding is that Claude for Manufacturing calculates the bid comparison in code and leaves the final choice to me. Correct?**

That is correct. The plugin's `supplier-quote-request` skill reads each returned bid into one supplier-bid shape and lists every field that the supplier did not supply. It then computes a comparison per quantity break (each order quantity being priced) in code, with source references for the figures. From that comparison it gives a recommendation and the reasons behind it. The buyer makes the decision, and the skill records who decided and when.